The federation environment variables, `ANTHROPIC_FEDERATION_RULE_ID` among them, are no substitute for a federation profile in Anthropic's beta Terraform provider on the Claude API. They fail wherever the API accepts an identity token only once, which is the default on GitHub Actions. `terraform apply` connects twice, and a Workload Identity Federation profile saves the access token for the second connection, while the variables do not. Select a profile with `ANTHROPIC_PROFILE` instead.